**404 and 429 from Zoom's create-meeting endpoint**

An HTTP 404 from Zoom's create-meeting endpoint means, as the Zoom plugin's example code reads it, that the target user either was not found or is not active; the code throws `User ${userId} not found or not active`. An HTTP 429 it reads as too many requests, throwing 'Rate limit exceeded. Try again later.' Remaining failures pass through with a plain rethrow:

```javascript
throw error;
```

This handling belongs to `createMeetingForUser`, in the "User and Meeting Creation Chain" use case of the Zoom plugin from Anthropic's knowledge-work-plugins repository.